# The `start` Skill of the Bio-Research Plugin

Anthropic's GitHub repository anthropics/knowledge-work-plugins includes a bio-research plugin for life science researchers. One of its skills, named `start`, sets up the researcher's bio-research environment and explores the available tools. The skill is meant for three situations: getting oriented with the plugin for the first time, checking which literature, drug-discovery or visualization MCP servers are connected, and surveying the analysis skills before a new project begins. In this plugin, MCP servers are the integrations that supply data sources and tools.

The skill's instructions have Claude take a biological researcher through five steps, in a fixed order:

1. Display a welcome message.
2. Check which MCP servers are connected.
3. List the analysis skills.
4. Mention the optional binary MCP servers.
5. Ask how it can help.

Step 1 shows this text:

```
Bio-Research Plugin

Your AI-powered research assistant for the life sciences. This plugin brings
together literature search, data analysis pipelines,
and scientific strategy — all in one place.
```

For step 2, Claude is told to test the connections by listing the available tools. The results are sorted under three headings, "Literature & Data Sources", "Drug Discovery & Clinical" and "Visualization & AI", and Claude reports which servers are connected and which are not yet set up.

Step 3 turns from servers to skills. The list has five entries: Single-Cell RNA QC, scvi-tools, Nextflow Pipelines, Instrument Data Converter and Scientific Problem Selection. The researcher therefore sees both the state of the connections and the analysis skills before being asked what the day's work is.